# On-call runbook: one customer failing, or all of them?

This runbook covers apps that use Linked billing (beta, Claude Platform OAuth) to charge Claude API requests to customers' own Claude organizations. Start by measuring how widely the refusals spread.

## Every request fails, whoever pays

Look for `enforced_spend_limit_reached`. Your organization has reached the monthly spend cap of its usage tier, and the Claude API now refuses all of its requests, customer-billed ones too. Customer-billed usage didn't get you there, since it doesn't count toward that cap, so investigate the traffic that you pay for.

## One customer gets a 402

The entry to read is `linked_organization_spend_limit_reached`. The API can return a 402 when nothing on the billed organization's account can pay, and the response leaves open whether the cause is missing credit or a spend limit. Ask the customer to check:

- the monthly spend cap that they set for your app
- their organization's monthly spend limit
- whether their account holds credit that can pay

## One customer has failed on every billed request since linking

Ask how they pay for Claude. An organization billed through the AWS, Google Cloud, or Azure marketplace can't be billed through Linked billing. It is refused either at the linking step or on each request billed to it, so a finished link doesn't clear it.

## What not to adjust

Raising the spend limits that you set for your organization or its workspaces changes nothing for customer-billed requests, because those limits don't apply to them. Three spend controls do apply: the customer's cap for your app, the customer organization's monthly limit, and your usage tier's monthly cap.